Adding Claude API access to a Go project takes one command and, typically, two imports. The command downloads Anthropic's Go SDK:

```bash
go get github.com/anthropics/anthropic-sdk-go/v2
```

Identifiers like `anthropic.NewClient` then come from importing `"github.com/anthropics/anthropic-sdk-go/v2"`, whose package name is `anthropic`. Settings handed to the client, for example an explicit API key, live under a separate path, `"github.com/anthropics/anthropic-sdk-go/v2/option"`. The project needs Go 1.25 or later.